**Add Session Resource on Claude Platform on AWS**

On Claude Platform on AWS, the beta Add Session Resource endpoint, which adds an uploaded file to a Managed Agents session, is served from a regional host. The example authenticates with curl's `--aws-sigv4` and `--user` options plus an `x-amz-security-token` header, and passes the workspace in `anthropic-workspace-id`:

```bash
curl https://aws-external-anthropic.$AWS_REGION.api.aws/v1/sessions/$SESSION_ID/resources \
    -H 'Content-Type: application/json' \
    -H 'anthropic-version: 2026-10-21' \
    -H 'anthropic-beta: managed-agents-2026-04-01' \
    --aws-sigv4 "aws:amz:$AWS_REGION:aws-external-anthropic" \
    --user "$AWS_ACCESS_KEY_ID:$AWS_SECRET_ACCESS_KEY" \
    -H "x-amz-security-token: $AWS_SESSION_TOKEN" \
    -H "anthropic-workspace-id: $ANTHROPIC_AWS_WORKSPACE_ID" \
    -d '{
          "file_id": "file_011CNha8iCJcU1wXNR6q4V8w",
          "type": "file",
          "mount_path": "/uploads/receipt.pdf"
        }'
```

The version header, beta header and JSON body match the api.anthropic.com example.